**What is Toffu? I saw it listed among the Claude plugins.**

Toffu is a plugin listed on the Claude marketplace, and it is aimed at marketing work. Its listing describes it as "Your AI marketing teammate" and says it pulls analytics and runs ad campaigns across Google, Meta, LinkedIn and more. The plugin links Claude to a company's marketing stack, which includes its ad accounts. Some of its tools only read data, such as query_campaign_performance and creative_report. Others can change an ad account, and those follow a two-step process: a tool such as propose_change stores the change and returns a preview, and apply_change runs it afterward.